**Editor's markup: an internal wiki page about the Compliance API**

Five sentences in the draft overstate what the Compliance API returns for a Claude Enterprise organization. Each is followed by its replacement.

**Draft:** "The Activity Feed shows our conversations with Claude."
**Replace with:** The Activity Feed logs resource events, such as authentication, chat creation, file uploads, project changes, and administrative actions. Message bodies and file contents require the chat, message, and file endpoints and a Compliance Access Key with `read:compliance_user_data`, and these cover Claude Enterprise content only.

**Draft:** "The feed goes back to the day we adopted Claude."
**Replace with:** It goes back at most to first enablement of the Compliance API, with no backfill. If we are enrolled in Access Transparency, those events are recorded even while the Compliance API is off, so some may be older.

**Draft:** "All Claude Code work is retrievable."
**Replace with:** The local session endpoints return sessions run on a user's machine under a Claude Enterprise sign-in. Neither the local nor the remote session endpoints return Claude Code cloud sessions, except those belonging to a project in the new projects experience.

**Draft:** "Session coverage is stable for every product."
**Replace with:** It is stable for Cowork, Claude Code, and Claude for Microsoft 365. It is in beta for Claude Tag, Claude Science, Claude in Chrome, the new projects experience, and the add-ins for Google Docs, Google Sheets, and Google Slides.

**Draft:** "A transcript is the whole story."
**Replace with:** No transcript contains thinking blocks. Local ones record requests to Claude and its replies, not device activity. Remote ones leave out some messages that Claude received and include `user` messages that are not from a person.